**Worked example: planning a support agent for two platforms**

A team builds a support agent with Claude Managed Agents on the Claude API and plans a second deployment on Amazon Bedrock. The agent uses the agent toolset, an MCP toolset and a custom tool named `add_ticket_note`, which the team's application executes.

**Availability.** Permission policies, which control which tool calls can run, are in beta for all models on both platforms. The same holds for Claude Platform on AWS and Claude Models on Google Cloud (Anthropic managed).

**Defaults.** The team's first agent definition sends no policy for either toolset. On the Claude API, that means `always_allow` for the agent toolset and `always_ask` for the MCP toolset. Amazon Bedrock assigns both of them `auto`, where the server allows, denies or asks, and falls back to `always_ask` where `auto` isn't available. The team decides to state each policy explicitly.

**The custom tool.** The handler reads `evaluated_permission` on each call. Suppose one call arrives as `allow`: the application adds the note and sends the result. A second arrives as `ask`: the application sends a `user.tool_confirmation` event first and adds the note only if its answer was `"allow"`.

**Stored data.** Sessions are stateful, and transcripts remain until the team deletes them. Managed Agents isn't eligible for zero data retention (ZDR), with self-hosted Managed Agents under Legacy ZDR as the exception, and it isn't eligible for HIPAA. That status applies to the `/v1/agents`, `/v1/sessions` and `/v1/environments` endpoints.